To rename a stored vault credential to "Example credential" and tag it with `environment` set to `production` using AWS keys, run the curl command below. It needs the region, vault ID, credential ID, access key pair, session token and workspace ID as shell variables.

```bash
curl https://aws-external-anthropic.$AWS_REGION.api.aws/v1/vaults/$VAULT_ID/credentials/$CREDENTIAL_ID \
    -H 'Content-Type: application/json' \
    -H 'anthropic-version: 2026-10-21' \
    -H 'anthropic-beta: managed-agents-2026-04-01' \
    --aws-sigv4 "aws:amz:$AWS_REGION:aws-external-anthropic" \
    --user "$AWS_ACCESS_KEY_ID:$AWS_SECRET_ACCESS_KEY" \
    -H "x-amz-security-token: $AWS_SESSION_TOKEN" \
    -H "anthropic-workspace-id: $ANTHROPIC_AWS_WORKSPACE_ID" \
    -d '{"display_name": "Example credential", "metadata": {"environment": "production"}}'
```

The command calls the beta Update a Credential endpoint as served by Claude Platform on AWS.